**Does the Python client do anything about idle connection timeouts?**

Yes, it takes one measure without being asked. Because idle connections time out on some networks, the Anthropic Python SDK applies a socket-level setting to lessen the effect on calls to the Claude API. It reduces the impact and is not a guarantee. The setting is TCP socket keep-alive, and a developer can override it by giving the client a custom `http_client`.